An `organization_id` or `profile` left in the provider block will be refused once Terraform targets Claude Models on Google Cloud (Anthropic managed). There, the beta Anthropic provider relies on Google Cloud's credentials instead of Claude API ones, and its range of resources is narrower. The block identifies a project and a workspace, supplied in this example by declared variables:

```hcl
provider "anthropic" {
  google_cloud_project = var.project
  workspace_id         = var.workspace
  platform             = "google_cloud"
}
```

This mode is chosen with `platform = "google_cloud"`.